**Is there one MCP test server that covers several protocol features at once?**

*I've been writing against the Model Context Protocol for a while and I'd like a single official server to test with, one that has more than just tools.*

Use Everything. It is one of the current official Model Context Protocol (MCP) reference servers, and it is built as a reference and test server. Everything includes prompts, resources and tools, so one server gives you all three to exercise.

That sets its purpose apart from the other reference servers, which are each built around a task such as file operations (Filesystem) or timezone conversion (Time). The code for Everything is in the `modelcontextprotocol/servers` GitHub repository under `src/everything`.